**Glossary: prompting terms for consistent Claude output**

**Prompt chaining.** Splitting a complex task into smaller, consistent subtasks so that each prompt to Claude covers exactly one. The benefit is fewer inconsistency errors across scaled workflows. A pipeline for product reviews might use one prompt to extract complaints, a second to group them and a third to write the summary.

**Scenario preparation.** Writing common situations into Claude's prompts along with the response expected in each. It readies Claude for diverse situations in a role-based application without a break in character. The technique is sometimes described as "training" Claude, but only as a figure of speech, because the prompt does all of the work.

**AcmeBot.** The persona in Anthropic's role prompting example, where Claude serves as an enterprise chatbot for AcmeTechCo. The remaining entries draw on it.

**Template placeholder.** A marker in a prompt template that is replaced by real content. AcmeBot's user turn has one for the end user's question, wrapped in XML tags and preceded by a sentence of introduction:

```text
Here is the user query for you to respond to:
<user_query>
{{USER_QUERY}}
</user_query>
```

**Rule for interaction.** A standing instruction on how the persona answers. One of AcmeBot's rules ties its answers to recognized standards: "Always reference AcmeTechCo standards or industry best practices".

**Sample reply.** A quoted response attached to a scenario, showing the expected wording. For a question on best practices, AcmeBot's sample reply is "Per ISO/IEC 25010, we prioritize...", which illustrates the standards rule by citing a specific standard.